A teaching assistant, Noor, opens dozens of student repositories in VS Code each week. Some contain their own Claude Code settings and MCP servers, the servers that give Claude extra tools, and she doesn't want those used just because she opened a folder. Until now she has looked through each repository for such configuration first.

The Claude Code extension for VS Code now asks her. Claude Code 2.1.323 (November 12, 2026) added a Claude Code trust prompt that appears before the first session in a folder you haven't trusted. Declining leaves the folder's settings and MCP servers unused.

Noor declines the prompt in student repositories. In her own course-materials folder she accepts it, because she does want the settings and MCP servers stored there.